**Q: How do I add an auto mode allow rule in Claude Tag?**

An allow rule pre-approves one action so Claude's permission checker doesn't stop it. To add one:

1. Go to **Claude's access > Channels** (`claude.ai/admin-settings/claude-tag?access=channels`).
2. Open the page of the scope to change: **Slack** for the whole organization, a workspace, or a channel.
3. On the **Advanced** tab, find **Auto mode allow rules** under **Sessions**.
4. Select **Add rule** and write one plain sentence.

Editing the list takes the same admin access as that scope's other **Advanced** settings. Claude then runs the named actions in every channel the scope covers without in-the-moment approval, so name the tool, action, and environment it allows.